**Q: Our Anthropic trace export destination shows as disabled and nobody on the team remembers touching it. Is there a way to see whether one of us did it or the API did?**

Look at `state.disabled.reason` in the `anthropic_beta_telemetry_destination` data source of the Anthropic Terraform provider. This read-only attribute tells whether a caller or the API disabled the OpenTelemetry destination and, when the API did, why.

It has four nested attributes:

- `caller`
- `invalid_address`
- `redirect`
- `sustained_failure`

For more context on a delivery problem, the same data source's `delivery_health.traces.last_error` holds a message describing the most recent failed delivery. If the API disabled the destination, enabling it again is done in the Console or through the API, because Terraform does not change `state`.